A retail support bot feels slow on questions like "is my usual item in stock?", and its token usage looks high for such short answers. The developer sees that Claude reads the customer's profile, looks up their orders and then checks inventory.

The cause is how standard tool use works on the Claude API. Every tool call is a round trip: Claude calls the tool, the result lands in Claude's context, Claude reasons about it, and only then does it call the next tool. Profile, orders and inventory in sequence make three round trips. Each one adds latency and tokens, even though most of the intermediate data is never needed again.

Programmatic tool calling (PTC) addresses this by letting Claude compose the calls into a script whose final output alone returns to Claude.